**What does `Authorization: null` do in `defaultHeaders`?**

*I keep seeing `Authorization: null` in client setups for the TypeScript SDK v1. When would I need it?*

It has two jobs in v1 of the Anthropic TypeScript SDK, which uses Claude API version `2026-10-21` and sends the API key as `Authorization: Bearer <key>`.

The first is for a proxy that reads `X-Api-Key`. You set that header yourself, and the `null` stops the key from also going out in `Authorization`:

```typescript
const client = new Anthropic({
  apiKey,
  defaultHeaders: { "X-Api-Key": apiKey, Authorization: null }
});
```

The second is for a client that has no credential because a proxy adds it. In v0 you could declare that with either `"X-Api-Key": null` or `Authorization: null` in `defaultHeaders`. Version 1 accepts only `Authorization: null`.